Two builds of Sanjay's hobby Model Context Protocol (MCP) client and server both announce the same early-stage add-on by the same name, yet they stopped understanding each other after he updated one side.

A matching name proves little at this stage. Under SEP-3392, the MCP Extension Lifecycle created 2026-09-25, Experimental and Beta extensions keep the same identifier through breaking changes, so the identifier carries no compatibility promise between revisions. Sanjay's two builds may implement different, incompatible revisions. For an Experimental extension, implementers SHOULD pin to a tag or commit. For a Beta extension, every breaking change MUST appear in a changelog with the revision that introduces it, so he can look there.

Authors are steered away from causing this: Experimental and Beta extensions SHOULD prefer additive changes, such as new optional fields or capability flags in the settings object.